A developer maintains an internal index showing where each Claude artifact is filed. After a teammate reorganized the research area, thirty entries point to old locations, yet his sync job saw only one move.

The job reads the Compliance API feed at `GET /v1/compliance/activities`, and one event is the expected result. `claude_artifact_folder_moved` records a folder for artifacts being moved into, out of or between other folders, by its owner or by someone else, whether or not a folder is shared. The artifacts and folders inside travel with it, but they are not recorded as moves of their own.

His job should therefore update the path of everything beneath a folder when that event arrives. It should also listen for `claude_artifact_folder_created`, which records a new folder for artifacts, made inside another folder or in none.